A hillclimb working directory keeps the state of an eval hill-climbing loop on disk. The loop edits a Claude-powered app and reruns a fixed eval over multiple rounds, possibly across multiple sessions, so saved state lets it survive interruption and lets the user see the history. `.claude/hillclimb/<flow-name>/` is a reasonable default location. The path is not mandatory, and the directory can be placed wherever it fits the repository.